**Code review: replace guesswork with structured fields**

The pull request adds a session viewer built on the Claude Agent SDK for TypeScript, pinned at 0.3.218. These are the author's heuristics, where every variable belongs to the viewer:

```ts
const denied = resultText.includes("denied");
const limited = MY_PREFIXES.some((p) => errorText.startsWith(p));
const partial = !assistantText.endsWith(".");
running += started ? 1 : -1;
showToast("All files rewound");
```

**Line 1.** Searching prose for "denied" is unnecessary. User messages gained `tool_result_meta` in 0.3.216, with `non_execution_kind` and `user_feedback`, for classifying tool calls that were denied, interrupted or cancelled.

**Line 2.** `MY_PREFIXES` is a hand-mirrored list. Version 0.3.211 exported `USAGE_LIMIT_ERROR_PREFIXES` and sibling buckets for classifying rate-limit messages. Add a comment that these were published as `@alpha`.

**Line 3.** Punctuation cannot show whether a message finished. An assistant message truncated by `interrupt()` carries `aborted: true`, a flag introduced in 0.3.214:

```ts
const partial = assistantMessage.aborted === true;
```

**Line 4.** The counter depends on pairing each `task_started` with a `task_notification`. Track the level instead: the `background_tasks_changed` system message, added in 0.3.203, delivers the complete set of live background tasks whenever membership changes.

**Line 5.** The toast can be wrong. Version 0.3.216 added an optional `skippedLinks` count to `rewindFiles` responses for paths that the rewind safety guards refused to restore or delete. Report that count when it is present and above zero.